**Audience-first planning for program data visualizations in Claude**

Audience-first planning is a step to complete before finalizing any chart, dashboard or slide deck that Claude builds from program data. It has two parts: identify the primary audience, then emphasize the metrics that resonate with that audience's priorities. The step exists because different stakeholders care about different data stories. Board members, major donors, grant officers, and staff and volunteers each look for something distinct in the same spreadsheet. Telling Claude who the audience is shapes both the complexity and the emphasis of the visualizations it produces.